**Mid leak check on a Claude Enterprise MCP tunnel: my install prints a CA fingerprint, and the Owner says it isn't under Certificates. Now what?**

If that install has ever connected to this tunnel, add its old certificate authority (CA) fingerprint from your records to the list of expected CAs. The proxy can be using an old CA that the command doesn't print. Do the same when such an install prints nothing at all. The Owner helps with this step.

Having no record changes the response. If a running proxy might still serve that CA and you have no record of its fingerprint, the Owner revokes no certificate on the tunnel, contacts your Anthropic account team, and still checks the tokens.